The MCP Client, in the basic Model Context Protocol (MCP) architecture, is the role played by the developer's own server. As a client, that server connects to one or more MCP Servers, which hold tools, prompts, and resources and call outside services. The same server also exchanges messages with Claude. It therefore communicates in two directions: with Claude on one side and with the MCP Servers on the other.